**Does web search in Claude for Government stay inside the FedRAMP High boundary? And do we have to get a connector for it first?**

No connector is needed, because web search is built in. Anthropic operates it inside the Claude for Government FedRAMP High boundary, with one exception: the call to the search provider's API is the one case where traffic leaves that boundary. Anthropic has a zero-data-retention agreement with the search provider.

Search isn't available until an administrator enables the **Web search** card on the Config page. Doing so requires acknowledging a disclosure that covers this data flow.